Olivia's data-extraction pipeline builds a fresh JSON schema for each supplier's invoice layout and fires off hundreds of calls at once. Partway through, some fail with HTTP 429. She runs the rejected schemas through a validator, finds nothing wrong, and is puzzled.

The Claude Messages API (`POST /v1/messages`) reports the cause in `error.details.error_code`, which here is `schema_compilation_rate_limit_exceeded`. The request's JSON schemas can't be compiled at the moment, usually because the organization has reached its schema compilation limit. That limit belongs to the organization, and it is the usual reason, not the only possible one.

The instruction for this code is to retry after the time in the `retry-after` header. Olivia puts the rejected invoices back in her queue with that delay and resends them once it has passed.